At Priyanka's logistics company, developer tools on macOS and Linux start through an in-house launcher program. She tried a shell export for Claude Code and worries about the processes that run detached from the terminal.

The variable she needs is `CLAUDE_CODE_PROCESS_WRAPPER`, available in Claude Code v2.1.208 or later. It takes an argv prefix, meaning a command placed in front of the launched command line, such as `/opt/corp/launcher`. Claude Code then uses it for the processes it starts from its own binary, such as the background service that hosts agent view sessions.

Placement matters. The variable belongs in the `env` block of user or managed settings, not in a shell export, so that the detached background service inherits it. Project and local settings can't set it.

```json
{
  "env": {
    "CLAUDE_CODE_PROCESS_WRAPPER": "/opt/corp/launcher"
  }
}
```

Claude Code ignores the variable on Windows.